**Q: We run Claude Code through Vertex. I believe a stalled response stream gets aborted after five minutes by default, and that I can turn that off. Have I got that right?**

Yes on both counts. Claude Code 2.1.169 restored a default 5-minute idle timeout on Vertex and Foundry. With the timeout in place, a stream that stalls is aborted instead of hanging indefinitely. To opt out, set this variable:

```bash
API_FORCE_IDLE_TIMEOUT=0
```

Opting out removes that default safeguard, which exists so that a stalled stream ends rather than hangs. The 2.1.169 change names Vertex and Foundry specifically, so it applies to your setup.